**Catching a merge that passed by luck**

A passing score does not prove that a merged agent connected its two jobs. The test is in the trace: did the second half really make use of the id, date or similar value that the first half turned up? That question is asked of each task involving both of the original subagents, passes included. Anthropic's single-agent-loop-kit makes this check part of step 2, "Merge two subagents", under the label "Read the chain tasks".